**Q: Am I remembering correctly that Wondr Health's AI coach got onboarding down to about ten minutes?**

Yes. According to Anthropic's case study on Wondr Health, the company's Claude-powered coaching layer, Wonda, turns onboarding into a 10-minute guided conversation. The same trust-building work historically took a human coach 30 to 60 minutes. The case study adds that the shorter start does not shorten the coaching relationship it leads into: Wonda handles the first interaction with the weight management program, and the participant then moves on to a human coach. When the case study appeared, this onboarding phase had been built and tested and was heading into a beta rollout.